**Q: Coming from apps where multitenancy is a tenant column in one shared database. How does that translate to self-hosted Claude Managed Agents?**

It doesn't carry over. In self-hosted Claude Managed Agents, each deployment serves one tenant at one trust level, so you separate tenants by running one deployment per tenant. Each of those deployments gets its own database, its own server API key, and its own workers.

Trust levels follow the same recipe. Use separate deployments to keep trusted code apart from untrusted code, or to set apart workers that reach systems only some callers may use. A tenant with two trust levels therefore needs two deployments. Environments inside one deployment can't replace this, because the server API key reaches every one of them.